**Is a 401 a bad sign?**

A student testing her first MCP server, which she wants to use as a Claude connector, opened its address and got a "not authorized" reply. She assumed the server was broken and began rewriting it.

That reply can be healthy. To check public reachability of a Claude MCP connector, she runs this from a public network, since claude.ai reaches servers over the public internet:

```bash
curl -i https://your-server.example.com/your-mcp-path
```

The question is whether the server answers at all. A `401` or a `405` status is fine, because either one shows the server returned a response. A timeout or a "connection refused" error is not fine, and it means the server isn't publicly reachable at that URL. Her `401` passes this check, so she can move on to testing for redirects.